**Q: Am I right that Jakob Emmerling's Code with Claude session on Legora's legal agent showed the thing running, and didn't just talk theory? Which features did it cover?**

Yes, the session included a live demonstration of Legora's legal-AI agent. As for features, the session description names three that Legora rebuilt around coding-agent principles: document editing, linting, and bulk review. Emmerling, a Staff Software Engineer at Legora, was billed to explain how that rebuilding was done and to let attendees see the agent live. The session is called "What legal agents inherit from coding agents: lessons from Legora," and its wider theme is what Legora could reuse from coding agents, what it had to translate, and what it had to invent.